The preserved-thinking 400 is the Claude API error for a request whose history before a replayed `thinking` block was edited, and its absence today promises nothing about later requests. That includes requests moved to a new organization or cloud account. A harness whose edits went unnoticed while `prefix_mismatch_behavior` was unset can start returning 400s. Two responses address the risk: fix the edits, or set `prefix_mismatch_behavior` explicitly.